Take a pod in the `prod` namespace of a Google Kubernetes Engine (GKE) cluster that should present a Google-signed token for `inference-worker@my-project.iam.gserviceaccount.com` when federating to the Claude API. The cluster must have GKE Workload Identity enabled, and the pod's Kubernetes service account must be bound to that Google service account. The binding is written in the metadata of the Kubernetes `ServiceAccount` object, using the `iam.gke.io/gcp-service-account` annotation:

```yaml
annotations:
  iam.gke.io/gcp-service-account: inference-worker@my-project.iam.gserviceaccount.com
```